Three weeks into a harder block of training, a retired postal worker called Henrik feels heavy on his long runs. General advice online tells him either to push through or to rest, and none of it takes account of what he has actually been doing.

With the athletedata plugin from the Claude marketplace, Henrik can ask in plain language, and Claude answers from his own numbers, according to the plugin's listing. The listed coverage includes training load, fitness, fatigue and form, along with how each one is trending. The trend matters for his question, because he wants to know the direction of the last few weeks and a single day's figure cannot show it. After connecting his watch's app through athletedata, he might type: "My legs feel dead. How have my training load, fatigue and form been trending lately?"